**We've used the same Claude API key for ages and nothing bad has happened. Is there any reason to change it?**

Yes. Anthropic's recommended practice is to rotate Claude API keys regularly, on a consistent schedule, rather than waiting for trouble. Rotation means creating new keys and deactivating the old ones. Every 90 days is one example of a suitable interval.

The routine helps minimize the potential risks if a key is ever compromised. That matters because a Claude API key works much like a credit card number: anyone who obtains and uses it incurs charges on your behalf.